A finance analyst at a logistics company watches the monthly Google Cloud bill climb and asks the engineering team whether any add-on for Claude deals with that kind of spending. The Claude plugin marketplace has a listing that matches the question: Followrabbit, a plugin that provides cloud cost optimization for GCP (Google Cloud Platform) infrastructure.

The match comes from its scope. The listing names GCP as the infrastructure that the plugin addresses, and GCP is where this company runs its systems. According to the listing, Followrabbit reviews changes for cost impact and auto-applies savings recommendations, using the followrabbit CLI, a command-line tool. The analyst can point the engineers to the listing at https://claude.com/marketplace/plugins/followrabbit.